**I tested different system prompts per Claude model and nothing broke. Why do people warn against it?**

Your test probably hit one of two cases where it passes. The Claude API's prefix check compares the current conversation with the record carried by a replayed thinking block. When the other model's blocks carry no conversation record, as observed with Claude Opus 5, per-model `system` prompts or tool sets get through. Separately, a block that the current model cannot read is dropped first and never prefix-checked at all. Don't generalize from those results. Whenever one model that runs the prefix check reads blocks from another that runs it, for instance Claude Opus 5.5 reading Claude Sonnet 5.5's, differing prompts or tools cause a prefix break.